**Reading screenshots and batches of images more reliably**

A computer use agent depends on understanding screenshots and the UI elements within them, and an extraction job may put several scanned pages into one context. Both workloads draw on the same underlying skill. Relative to earlier Claude models, two versions handle image processing and data extraction better, particularly with more than one image present, and that progress extends to more dependable screen interpretation in computer use. Those versions are Claude Opus 4.5 and Claude Opus 4.6, with their improved vision capabilities.